**Q: Can I watch tokens arrive live for a request inside a Claude batch, the way my chat UI does?**

No. Streaming is unavailable in the Message Batches API, and a batch request can't set `stream`. The Anthropic Python SDK reflects this in its types, where a batch request's `params` is built with `MessageCreateParamsNonStreaming`:

```python
from anthropic.types.message_create_params import MessageCreateParamsNonStreaming
from anthropic.types.messages.batch_create_params import Request

request = Request(
    custom_id="request-1",
    params=MessageCreateParamsNonStreaming(
        model="claude-opus-5-6",
        max_tokens=16000,
        messages=[{"role": "user", "content": "Explain quantum computing basics"}]
    )
)
```

Batches are processed asynchronously, so you poll until the batch has ended and then read each message from the results. Remove `stream` from any request that you move from the chat UI into a batch.